Claude's instructions in a brewery's distribution channel changed overnight, and the developer on call wants to know whether one of the company's two automation jobs did it. Each job uses its own key.

The answer is in the event's actor. When a change comes through the Claude Tag API, the Activity Feed event names an `api_actor`, and that actor carries the ID of the Enterprise Admin API key that made the request. The ID starts with `apikey_`.

The developer finds the overnight `ccr_agent_updated` event, which marks a setting change on a Slack channel or workspace. If its actor is an `api_actor`, she compares the `apikey_` ID with the IDs of the two jobs' keys. The event exists only if the organization's Compliance API was on at the time. The Claude Tag API is in beta and is offered to Claude Enterprise organizations only.